**Pull request description: spend collector for a multi-platform Claude deployment**

*Summary.* This change adds a job that gathers Claude spend for three environments. The Usage and Cost Analytics API doesn't cover them alike, so each has its own path.

*Claude Platform on AWS.* The job loops over every region that our code uses and sums the results, because one request there returns a single region's workspaces.

*Amazon Bedrock.* No analytics call is made. The API's documentation page lists neither Bedrock, Vertex AI nor Microsoft Foundry traffic, so we can't presume it is included. We asked whether this traffic appears under an organization whose report credential we hold, and it doesn't. The job reads the `usage` objects that the application logs; the platform's billing view is the alternative.

*Claude Enterprise, seat-based plan.* Output is labeled "usage credits only", which is all that either endpoint reflects on such a plan.

*Query construction.* Token reads look like this:

```
GET /v1/organizations/analytics/usage?group_by[]=model&starting_at=<UTC midnight>&ending_at=<UTC midnight>&limit=1000
```

Both ends of the range fall on UTC midnights, whatever the operator's local time zone.

Reads of `GET /v1/organizations/analytics/cost` group by `model` plus `token_type`, for the cache split in money, and `cost_type`, which returns `web_search`, `code_execution` and `session_usage` as separate rows. Grouping by `service_tier` reveals batched spend; the job skips it for the Claude Enterprise organization, where that split isn't available.

*Reviewer focus.* Please check the collector against the API's date limits, row paging and empty-result rules, since these govern how each read must be made.